**We're rolling Claude Code out to a whole team. What topic should I look up for central settings and policy?**

Look up Claude Code administration. It covers managed settings and policy, and it is the recommended place to go when you're introducing Claude Code across a team.

Billing is a separate topic: costs and usage explains how the work is billed on your plan. Sharing ways of working is separate too. A prompt that works for your project can be saved as a skill, which anyone on the team can run as a `/command`, and project conventions go in CLAUDE.md so every session starts with that context. For managed settings and policy themselves, administration is the topic you want.